**Q: We're modeling costs for a translation product. Customers link their own Claude organizations, so I put our bulk Message Batches jobs in the "customer pays" column. Our finance lead doubts that. Who's right?**

Your finance lead is. Linked billing, the beta Claude Platform OAuth feature that charges a linked customer's Claude organization, doesn't work with Message Batches. Send every request in a batch as one that your app pays for, either with `bill_to` set to `self` or without `billing_policy`. Those requests are billed to your organization in the normal way, so move them to your own cost column.

The endpoints that can bill a customer are the Messages API (`/v1/messages`, except with billable code execution) and OpenAI SDK compatibility (`/v1/chat/completions`). If Anthropic has limited your organization to billing customers, Message Batches aren't available to you at all.